`compose-sandbox` and `default` are the names of the environments that come with a self-hosted Claude Managed Agents install. The first is created by the quickstart stack and the second by the Helm charts. A session takes an environment's ID rather than its name, so list the environments to see both:

```bash
ant beta:environments list
```

Running your own workers changes where the ID comes from: use the one that the admin CLI printed.